**How the Validate External Key endpoint tests a KMS key**

The Claude API's beta organization API includes an endpoint named Validate External Key. An external key config points to a key that the customer holds in their own KMS (key management service), and this endpoint checks that config against the KMS so an administrator can confirm the key really works. The request is `POST /v1/organizations/external_keys/{external_key_id}/validate`.

The check is an actual cryptographic operation. Anthropic runs an encrypt/decrypt roundtrip against the configured KMS key. Anthropic waits as long as 30 seconds for that roundtrip to finish, so a caller should expect the request to take up to about half a minute when the KMS is slow or unresponsive.

The outcome is reported in the response's `status` field, which has two possible values. `"success"` means the encrypt/decrypt roundtrip completed. `"failure"` covers two cases: the roundtrip failed, or no result arrived within the 30-second wait. A timeout is therefore not a separate status. An administrator who sees `"failure"` reads the accompanying `error` message to learn more about the failure.